**I can pass hook callbacks straight into `query()`, so which Agent SDK function do I call to register a skill from code?**

There isn't one. The Claude Agent SDK offers no programmatic API for registering skills, the markdown files that give an agent specialized knowledge and invocable workflows. A skill has to exist as a file on disk at `.claude/skills/<name>/SKILL.md`, where `<name>` is a folder for that skill, as in `.claude/skills/code-review/SKILL.md`.

The SDK finds the file through `settingSources` (`setting_sources` in Python); skills in `.claude/skills/` are discovered when the list includes `"project"`. The `skills` option on `query()` may look like a registration point, but its job is to control which skills the main agent can invoke.